To qualify for a study, a potential participant has to satisfy every one of the characteristics that define the population being studied; these are the inclusion criteria. A protocol should say so explicitly, stating that eligibility depends on meeting all of them, before listing them one by one. That definition and instruction come from Section 5.1 of the NIH/FDA clinical trial protocol template shipped with the clinical-trial-protocol skill in the anthropics/healthcare GitHub repository.